**`instructions` joins text across levels**

`instructions` is cumulative in the Claude Tag API, which is in beta for Claude Enterprise organizations only. Where settings such as `model` take the nearest level's value, this one combines the text of every level. The order is broadest first: the organization's Slack defaults, then the workspace, then the channel, with a blank line between the pieces. If no level sets any text, the value is `null`.